A pipeline engineer supporting several wet-lab teams is tired of pasting the same mapping steps into every notebook and would like a single call.

The scvi-tools skill in Anthropic's bio-research plugin defines one in its scArches guide, `map_query_to_reference`, which maps new cells onto a pre-trained reference model:

```python
def map_query_to_reference(
    adata_query,
    reference_model_path,
    model_type="scanvi",
    max_epochs=100,
    confidence_threshold=0.5
):
```

`adata_query` is an AnnData object with raw counts, and `reference_model_path` points to the saved model. `model_type` is "scvi" or "scanvi". `max_epochs` sets the fine-tuning epochs, and `confidence_threshold` is the minimum prediction confidence, used for scANVI. The function returns two things, the mapped AnnData and the query model, as in the guide's usage example:

```python
adata_mapped, model = map_query_to_reference(
    adata_query,
    "reference_scanvi_model/",
    model_type="scanvi"
)
```